A graduate student named Tomasz has inherited a research repository that mixes Java classes with Python scripts and configuration files. Before he sets up language tooling for Claude Code, he wants to know which of these files a Java plugin would handle.

The jdtls-lsp plugin, from Anthropic's claude-plugins-official repository, lists exactly one supported extension: `.java`. The plugin supplies Eclipse JDT.LS, a Java language server, which is a program that provides code intelligence and refactoring for Java code in Claude Code.

Tomasz can therefore sort his repository by file ending. Every file that ends in `.java` falls within what jdtls-lsp supports. His Python scripts and configuration files have other extensions, and none of those appear on the plugin's supported list.